**An intern's session runs where the seniors work**

An architecture firm set up two places for its agents to run. One has plain scratch space, and the other can reach the shared drive of final drawings. An intern, meant only for the first, starts a session in the second without any error.

Self-hosted Claude Managed Agents worked as designed. Those two places are environments in one deployment, and environments don't keep trust levels apart. Every caller with a role can run sessions in every environment, with whatever network and files that environment's workers can reach. Workers are the programs that run the agent's shell and file tools. The server API key also reaches every environment.

Each deployment serves one tenant at one trust level. To reserve the drawings drive for senior staff, the firm moves that workload to a deployment with its own database, server API key and workers.